The acceptance threshold for a SEP, a Model Context Protocol (MCP) proposal, is affirmative votes from more than half of all eligible voters, as set by SEP-3398 (accepted 2026-10-14). Abstentions and absences are not counted as approval, and a majority of the people attending a meeting does not suffice by itself. When a majority votes to reject, the proposal is rejected. Otherwise, a proposal that falls short of the threshold returns for revision or later review.